Behaving like the old code is not the final check on a module rewritten with the code-modernization plugin; the result is also held up against the target stack's best practice. Findings from that review are sorted by severity: HIGH items get applied to the code by Claude, while everything else is written into the transformation notes. This architecture review is Step 5 of the `modernize-transform` command, and it is carried out by a subagent called architecture-critic.